**Code review flagged my Python history for having two `tool_result` blocks with the same `tool_use_id`. Is that a bug?**

For an async tool on the Claude API, it's the intended shape. The first block for `toolu_01` has `"status": "running"`. The second is the late result, which is final and needs no `status`. It travels in the same `user` message as the answer to the `wait` call, `toolu_02`. With the Anthropic Python SDK (use the latest version):

```python
client = anthropic.Anthropic()

response = client.messages.create(
    model="claude-opus-5-6",
    max_tokens=1024,
    tools=[
        {
            "name": "run_tests",
            "description": "Run the test suite of one package. A run takes minutes.",
            "input_schema": {
                "type": "object",
                "properties": {"package": {"type": "string"}},
                "required": ["package"],
            },
        },
        {"type": "wait_20261101", "name": "wait"},
    ],
    messages=[
        {"role": "user", "content": "Run the tests of the api package and tell me what failed."},
        {"role": "assistant", "content": [
            {"type": "tool_use", "id": "toolu_01", "name": "run_tests", "input": {"package": "api"}},
        ]},
        {"role": "user", "content": [
            {"type": "tool_result", "tool_use_id": "toolu_01",
             "content": "Started job 12. The tests are still running.", "status": "running"},
        ]},
        {"role": "assistant", "content": [
            {"type": "text", "text": "The tests are running."},
            {"type": "tool_use", "id": "toolu_02", "name": "wait", "input": {}},
        ]},
        {"role": "user", "content": [
            {"type": "tool_result", "tool_use_id": "toolu_02", "content": "A result arrived."},
            {"type": "tool_result", "tool_use_id": "toolu_01",
             "content": "227 passed, 1 failed: test_login"},
        ]},
    ],
)
```

The two `toolu_01` results need a response from Claude between them, as they have here.